The MuleSoft MCP server, a Model Context Protocol server listed as the MuleSoft plugin in the Claude marketplace, has four cost tools in its listing: `fetch_cost_overview`, `fetch_cost_instances`, `fetch_cost_instance_timeseries` and `fetch_cost_optimization_recommendations`. Every one of the four names starts with `fetch_cost_`. Cost is also among the measures, with traffic and performance, that the listing says the server's Monitor feature tracks across every service.